**Why a developer cannot simply dial in a response length**

The point at which a Claude API response ends is chosen by Claude, unless a hard ceiling truncates it first. Reducing spend on generated text therefore means constraining the model more tightly, for example by telling it precisely what a complete answer looks like or by adjusting effort to limit reasoning. The Claude Cookbook's cost optimization checklist groups this under output token management.